**Q: I have an OAuth token rather than an API key. I dropped it into `x-api-key` in my raw HTTP call to the Claude API, figuring a credential is a credential, and got a 401. Is the token bad?**

The token may be fine, but the header is wrong. Sending an OAuth bearer token via `x-api-key` causes a 401 `authentication_error` on the Claude API. For raw HTTP calls, meaning requests where you write the headers yourself, an OAuth token goes in the `Authorization` header with the `Bearer` prefix:

```
Authorization: Bearer <token>
```

Replace `<token>` with your token and stop passing it as `x-api-key`. A 401 is not retryable, so resending the original request won't help until the token is moved to the right header.